**Two graders for one prompt evaluation**

A prompt evaluation runs a prompt against a set of test cases and scores what comes back. For prompts sent to Claude through Amazon Bedrock, the scoring can be split between two graders. A model grader is a model that reads the response and judges it. A code grader is ordinary program code that inspects the response mechanically.

Code-based grading adds a layer of validation: it checks whether the output follows the correct format and has valid syntax. It is especially useful when Claude is asked to generate code, JSON, or regular expressions, since each of these can be handed to a parser.

The code grader is responsible for two criteria:

- **Format compliance.** The output should contain only the requested format (Python, JSON, or regex), with no explanations.
- **Valid syntax.** The output should parse or compile successfully.

Task following belongs to the model grader. It considers whether the response addresses the user's task and whether the code is accurate. Take a test case that asks for a Python function that reverses a string. The code grader is concerned with whether the reply is bare Python that parses, while the model grader is concerned with whether the function does what was requested.

Each format type gets its own validation function, so there is one for JSON, one for Python, and one for regular expressions. Scoring is all or nothing. Output that parses successfully earns a perfect 10, and output whose parsing fails with an error earns 0. The validators give no partial credit for output that nearly parses.